**Declining the terms without losing earlier answers**

After marking its organizations in the setup prompts, an approved Claude Platform company may worry that backing out of the terms discards that work. The marked use survives, which matters because eligible **Internal use** organizations get the data retention exemption from it. To decline the terms for the beta Enterprise Frontier Safeguards program in the Verification Portal, click **Finish without terms**. Should that button be absent, **Cancel** preserves the markings just as well, though a new organization isn't created by either.